The ecosystem tests are a test suite in the `ecosystem-tests/` directory of the anthropics/anthropic-sdk-typescript repository, which holds the Anthropic SDK for TypeScript (`@anthropic-ai/sdk`). They install the SDK from an `npm pack` tarball into small projects and run those projects against a local mock server, `mock-server.mjs`. The suite checks what users actually get from the package across five dimensions: runtimes, module systems, TypeScript configs, package managers and bundlers.